An online library of arbitration awards has a question box, and subscribers say it returns awards that are near the topic but not the right ones. The awards are long, and practitioners need the exact decision. The developer built the feature with basic retrieval-augmented generation (RAG), the usual way to search a document collection with an LLM.

Both warning signs are present here. A basic RAG approach might be insufficient when documents are large or when precise information retrieval is crucial. In those scenarios the option to consider is summary indexed documents, an advanced RAG approach.

To apply it, the developer has Claude generate a concise summary of each award in the library. When a subscriber asks a question, Claude ranks the relevance of each summary to that query. The Claude Cookbook summarization recipe (https://platform.claude.com/cookbook/capabilities-summarization-guide) includes a code-based example.